Every week a nonprofit's office manager receives a mixed pile of agreements and wants the same questions answered for each: who signed, what it covers, and what dates matter. A volunteer developer offers to automate it in Python.

The guided legal summary prompt from the Claude Cookbook guide "Summarization with Claude" (August 2024) fits, because it lists fixed categories and can be given any type of document:

```python
prompt = f"""Summarize the following legal document. Focus on these key aspects:
1. Parties involved
2. Main subject matter
3. Key terms and conditions
4. Important dates or deadlines
5. Any unusual or notable clauses
Provide the summary in bullet points under each category. Wrap your entire summary in <summary></summary> tags.
Document text:
{text}
"""
```

The variable `text` holds the agreement. The guide sends this prompt to `claude-sonnet-5-5` through the Messages API with `stop_sequences=["</summary>"]`. On its sample sublease, the reply had five numbered headings with bullets under each.